A paralegal in Leeds must get a site manager's recollection into a trial statement. She knows the words have to be his, and she wonders whether an AI assistant can do anything useful at all.

The deposition-prep skill in Anthropic's litigation-legal plugin (claude-for-legal repository) lists five tasks Claude will take on for statements under PD 57AC, which governs such trial witness statements in England & Wales:

1. Prepare question prompts to elicit the witness's actual recollection.
2. Capture and organize what the witness says, in the witness's words.
3. Generate the list of documents the witness was shown.
4. Run a PD 57AC compliance checklist against a statement the witness has drafted.
5. Draft the solicitor's certificate of compliance.

The skill draws its boundary in two sentences: "I help you get the witness's evidence into the statement. I don't write the evidence."